**Hovering without clicking in the computer toolset**

Hovering over a point without clicking is the only use that the Claude API's beta Messages reference gives for the computer toolset's cursor-movement action. When the goal is a click, the description says to use a click action directly. For a hover, the call supplies an (x, y) pixel coordinate and the cursor moves there. The action that does this is `mouse_move`, with `BetaComputerMouseMoveInput` as its input.

```json
{
  "type": "tool_use",
  "id": "hover_1",
  "input": { "coordinate": [812, 45] },
  "name": "mouse_move",
  "toolset_name": "computer"
}
```